The rfq-to-quote skill in Claude for Manufacturing spells out what happens when a connection or input is missing. With no ERP (NetSuite or Infor M3), steps 5 and 6, the provisional bid/no-bid and the cost-history pull, both degrade to document-based comparables, and the chain says so. With no capability profile, step 3 cannot run its constraint check, and the skill reports that rather than a clean check. With no Microsoft 365, the RFQ is accepted pasted or uploaded and the rest of the chain is unchanged.